Creating a BigQuery view over REST differs from creating a table in one part of the request body. Where a table supplies `"schema":{"fields":[...]}`, a view supplies this in its place:

```json
"view":{"query":"...","useLegacySql":false}
```

An ordinary table body looks like `{"tableReference":{...},"schema":{"fields":[...]},"timePartitioning":{"type":"DAY","field":"ts"},"clustering":{"fields":["a","b"]}}`. Both kinds of body are sent to `POST /projects/{p}/datasets/{d}/tables` (project `{p}`, dataset `{d}`), the create endpoint described in the bigquery plugin's bigquery-api skill from anthropics/claude-tag-plugins.